# Lab: watch an agent's version history respond to updates (Python)

This lab uses Claude Managed Agents (beta) and assumes a Python `client` plus an `agent` whose stored `multiagent` block, the delegation settings, has the type `multiagent_20261001`. None of the calls sends `version`, so each applies unconditionally. Some behavior differs on Amazon Bedrock.

**Step 1. Send a change, then send it again.**

```python
first = client.beta.agents.update(
    agent.id,
    description="Writes and reviews code.",
    metadata={"team": "payments"},
)
second = client.beta.agents.update(
    agent.id,
    description="Writes and reviews code.",
    metadata={"team": "payments"},
)
print(first.version, second.version)
```

With no other writer in between, both numbers match. The second request changes nothing, so it is a no-op that returns the existing version.

**Step 2. Add a different metadata key.**

```python
client.beta.agents.update(agent.id, metadata={"tier": "internal"})
```

The agent now holds `team` and `tier`. Omitting `team` preserved it, because `metadata` merges per key.

**Step 3. Clear several things in one request.**

```python
cleared_agent = client.beta.agents.update(
    agent.id,
    description=None,
    metadata={"team": None},
    multiagent={"type": "multiagent_20261001", "workflows": None},
)
```

The description is now empty and `team` is deleted, while `tier` survives. Dynamic workflows are on, since the null returns `workflows` to its default.

**Step 4. Read the history.**

```python
for version in client.beta.agents.versions.list(agent.id):
    print(f"Version {version.version}: {version.updated_at.isoformat()}")
```

The endpoint paginates its results, and the SDK can retrieve all pages, so this loop needs no paging code. Each line shows a version number and its `updated_at` time. The repeated call from step 1 has no line of its own.